A security lead is filling in a comparison sheet for an on-site AI deployment. One row asks whether the model maker's own enterprise protections come along when the model runs in her company's building, and at what stage of release they are.

For Claude via AWS AI Factories, which runs Claude on AWS-operated infrastructure in the customer's own data center, Anthropic said that its Enterprise Frontier Safeguards will be available. Two details belong on her sheet. Anthropic used the future tense, saying the safeguards "will be available." And Enterprise Frontier Safeguards were in public beta at the time of the announcement. Anthropic mentioned them alongside the point that inference, the running of the model, takes place entirely in the customer's data center, with prompts and outputs staying in the customer's environment.